Reviewing a colleague's pull request, Siobhan notices that their Model Context Protocol (MCP) server closes notification streams with the same metadata it attaches to ordinary results, adding nothing about which stream ended. In MCP version 2026-07-28, the result of a `subscriptions/listen` request has its own metadata type, `SubscriptionsListenResultMetaObject`. It extends `ResultMetaObject` with one required key, `io.modelcontextprotocol/subscriptionId`:

```ts
interface SubscriptionsListenResultMetaObject {
  "io.modelcontextprotocol/serverInfo"?: Implementation;
  "io.modelcontextprotocol/subscriptionId": RequestId;
  [key: string]: unknown;
}
```

The optional `io.modelcontextprotocol/serverInfo` key is inherited from `ResultMetaObject`. Other keys are allowed by the type, but all key naming rules from `MetaObject` apply. Siobhan asks her colleague to add the subscription ID to `_meta` in the closing result, and to check any extra keys against the `MetaObject` naming rules and reserved prefixes.